`verify_mandates` is a custom tool in the Claude Cookbook fraud-review agent (Claude Managed Agents with MongoDB Atlas) that validates a transaction's AP2 mandate chain, meaning the Checkout and Payment Mandate JWTs. It checks signature, constraints and double-spend. The system prompt makes the result a hard gate. If the tool returns `valid=false`, `constraints_satisfied=false` or `double_spend_detected=true`, the agent is instructed to call `record_decision` immediately with `decision="reject"` and skip the remaining steps for that transaction. Any one of the three results is enough.